**I want to show which agent version each thread used. Can I always get that from the thread object in Managed Agents?**

Only for some threads. In Claude Managed Agents (beta), the `agent` field of a `SessionThread` has three forms. The normal one is a resolved snapshot of the agent config: `id`, `name`, `model`, `system`, `tools`, `skills`, `mcp_servers` and `version`. An advisor thread, used when the agent consults an advisor mid-turn, has just two fields: `{"type": "advisor", "model": ...}`. A thread of an agent that a workflow or the coordinator defines has the `inline` form, which is the session agent's config without `id`, `version` or `multiagent`, and with its own `name`, `description` and `system`. Neither the advisor form nor the `inline` form has a `version` to display.